**Questions and answers about the Send plugin for Claude**

*What does Send do?*
It takes HTML of any kind that a user has created in Claude and publishes it as a sharable link. Send appears as a plugin in the Claude marketplace on claude.com, under the tagline "Create HTML in Claude. Share it with Send."

*Which tools does the plugin include?*
There are two: CreateDocument and EditDocument.

*Who is it intended for?*
The listing addresses seven groups, namely creators, real estate professionals, educators, agencies, consultants, founders, and sales teams with their sales engineers.

*Can a published page collect leads?*
Yes, according to the listing. Leads, which are details of prospective customers, can be captured and exported by webhook, an automated message between web services. The destinations named are Slack, HubSpot, Clay, Apollo, Salesforce and Attio, or a customer relationship management (CRM) system.

*Is there any control over access, or any measurement?*
The listing offers password protection and analytics. It also says Send can be used with Notion, Dropbox, Figma and Drive.

*What would people outside sales make with it?*
Per the listing, an agency might produce logos, graphics, slogans, advertising campaigns and press releases. An educator might produce quizzes, handouts, lesson plans and curricula. In real estate the documents include representation contracts, purchase agreements, closing statements, deeds and leases, while creators can write stories, articles, newsletters, online help documentation and blog entries.